**My project has a Python backend and an npm frontend. I figure the webapp-testing skill's server helper only handles one at a time, so I need to launch it twice?**

A single call covers both. `scripts/with_server.py`, the helper in Anthropic's webapp-testing skill (anthropics/skills repository), supports multiple servers: you repeat the `--server` and `--port` pair once for each. The skill's backend-plus-frontend example is:

```bash
python scripts/with_server.py \
  --server "cd backend && python server.py" --port 3000 \
  --server "cd frontend && npm run dev" --port 5173 \
  -- python your_automation.py
```

The backend gets port 3000 and the frontend gets port 5173. After the last pair, `--` introduces the command to run, which here is the Playwright automation script.